**Operations calendar: what you own when `setup.enabled` is false**

The Helm chart for MCP tunnels on Claude Platform (research preview) can run without Workload Identity Federation. With `setup.enabled: false` it calls no API, runs no setup component and schedules no cert-renew CronJob, so these duties fall to an operator.

**Before install, in the Claude Console.** Create the tunnel and obtain its token. To note the domain, visit the MCP tunnels page (`platform.claude.com/workspaces/default/resources/mcp-tunnels`), select the tunnel's workspace in the sidebar picker, and read the tunnel's detail page.

**Before install, with `openssl`.** Generate a certificate authority (`data/ca.crt`, `data/ca.key`) and register `data/ca.crt` in the Console. Create an RSA 2048 signing request with subject `/CN=${TUNNEL_DOMAIN}`, write the server extensions to `data/tls.ext`, and sign:

```bash
openssl x509 -req -in /tmp/server.csr \
  -CA data/ca.crt -CAkey data/ca.key -CAcreateserial \
  -out data/tls.crt -days 90 \
  -extfile data/tls.ext
```

This form runs on OpenSSL 1.1.x. The alternative flag, `-copy_extensions`, exists only in 3.0 and later.

**Before install, in the cluster.** Load the credentials. The first command changes nothing if the namespace is already there.

```bash
kubectl create namespace mcp-tunnel --dry-run=client -o yaml | kubectl apply -f -
kubectl -n mcp-tunnel create secret generic mcp-tunnel-token \
  --from-literal=tunnel-token='eyJ...'
kubectl -n mcp-tunnel create secret generic mcp-tunnel-cert \
  --from-file=tls.crt=data/tls.crt \
  --from-file=tls.key=data/tls.key
```

**From signing day onward.** The `-days 90` flag sets the server certificate's lifetime, and nothing in the release renews it. A fresh certificate must be signed with `data/ca.key`, so that file needs a home that is both secure and durable.